An IT administrator keeps a wiki page telling developers which commands their coding assistant may run freely, which need a human look, and which are forbidden. Nothing enforces the page, and few people read it.

Claude Code's permissions system covers the same three outcomes. Permission rules decide whether a tool call runs, is blocked, or asks for approval first. A tool call is an action that Claude Code takes, such as running a Bash command. As an administrator, he can also set rules in managed settings, so the wiki's three lists become actual rules.

He should keep two limits in mind while writing them. A Bash rule misses some command forms, so it won't match every way of writing a command. Rules also combine with permission modes, so he needs to check how his rules behave under the mode in use.